An AWS account link, one kind of Anthropic's linked cloud accounts, shows Anthropic that your organization administers a given AWS account. It covers two platforms in that account: Amazon Bedrock and Claude Platform on AWS. The link is not an approval, so each program still has to be approved for the organization, and a program works only on a platform that offers it. Getting Enterprise Frontier Safeguards or zero data retention on Amazon Bedrock is an exception to the usual setup: that link is started from AWS.